**Q: All I want is a clickable link at the bottom of Claude Code whenever an ID shows up in the conversation. Do I have to write a status line script for that?**

No script is needed. Configure the `footerLinksRegexes` setting instead. It adds clickable link badges to the Claude Code footer when an ID appears in the conversation.

A custom status line is a different tool. It runs a shell script that reads JSON session data on stdin, and Claude Code displays the script's output in a separate row above the footer badges. That approach suits things like context usage, session cost or git status. It also makes Claude Code hide some footer hints, such as `? for shortcuts`. When link badges for IDs are your only goal, `footerLinksRegexes` is the setting to use.